**A version mismatch can break a restore**

Suppose a Kubernetes deployment of self-hosted Claude Managed Agents uses a database server on major version 16, but the client tool on the upgrade machine has another major version. Restoring the database can fail in that setup. The rule is to use the same major version as the server (16 or later), and to verify connectivity before the upgrade begins, taking the password from the `cma-server-db` Secret if the install is a default one. The tool that these requirements apply to is `pg_dump`.